Striking through text in Claude Docs can be done with either of two combinations: Ctrl+Shift+S or Ctrl+Shift+X on Windows, and Cmd+Shift+S or Cmd+Shift+X on Mac. The other text styles each have a single shortcut made of one letter and Ctrl (Windows) or Cmd (Mac). For code the letter is E, for underline it is U, for italic it is I, and for bold it is B.